Three dishes get pasted into staging before each release of a menu-description writer for restaurants. If Claude's text for those three sounds appetizing, the build ships. When the manager asks whether she can rely on this check to block a bad release, nobody on the team says yes.

That question is the standard for an eval of a Claude app: it should be usable for making deploy decisions. An eval consists of input examples, a way to run the app on each one, and a way to grade each output. To reach the standard, the team must recognize the inputs as the cases they care about and agree that the grades measure the right thing. The `/claude-api build-eval` command builds toward that bar, and it pauses for a clear yes on both the inputs and the grading method before building on them.